`/open` is a slash command in the PDF Viewer plugin for Claude, and it opens a PDF in the interactive viewer. That viewer is the live interface in which the plugin lets users view, annotate, and sign PDFs. The plugin's other three commands, `/annotate`, `/fill-form` and `/sign`, deal with markup, form fields and signatures respectively.